A DevOps engineer at a logistics firm is tired of clicking through a web dashboard to manage her team's computer-vision projects. She wants those operations in scripts that she can run from a terminal.

Her team works in Ultralytics Platform, so the relevant piece is the `platform-cli` skill in the Ultralytics YOLO plugin for Claude. It is meant for operating Ultralytics Platform from a terminal, a script or app code. One route is the `ul cloud` command-line interface, whose commands follow this pattern:

```
ul cloud RESOURCE OPERATION key=value
```

`RESOURCE` and `OPERATION` are placeholders, and options are written as `key=value` pairs. For work inside application code rather than a shell, the skill also covers the Python SDK, published on PyPI as `ultralytics-platform`.